A customer-survey analyzer cuts responses into batches sized by a rule of thumb, worked out on Claude Sonnet 4.6, for how many tokens a page of text holds. On Claude Sonnet 5.6 the same batches register as noticeably larger, and the developer hunts for a bug that duplicates text.

Nothing is duplicated. A tokenizer splits text into the tokens that are counted and billed, and these models use different ones. Claude 4.7 and later models, along with Claude Mythos Preview, use a newer tokenizer that produces approximately 30% more tokens for identical text. Claude Sonnet 4.6 and earlier models use the previous one. The newer tokenizer contributes to those models' improved performance on a wide range of tasks.

A batch of 50,000 tokens might become about 65,000. Because the exact increase depends on content and workload shape, the developer should recalibrate the rule on real survey responses.